# Resource AS Expected Issuer (MCP Inspector)

**Resource AS Expected Issuer** (`oauth.expectedIssuer`) is an MCP Inspector setting for enterprise-managed authorization, the flow that exchanges an enterprise IdP sign-in for an ID-JAG and redeems it at the resource authorization server. The setting limits the client credentials used in that redemption to the authorization server you name. If the issuer does not match, the Inspector stops before the ID-JAG exchange: no ID-JAG is minted and no client credential is sent. For as long as it is set, **Skip issuer metadata validation** is ignored for that server.